**`etok_...`: the environment key's ID**

`etok_...` is the ID of the environment key that `cma-server-admin bootstrap` prints for your own workers on a self-hosted Claude Managed Agents server. It appears with the expiry, near the key itself:

```text
export ANTHROPIC_ENVIRONMENT_KEY='sk-ant-oat01-...'
# key id: 'etok_...'  expires: '...'
```

The key is displayed once and stops working after 365 days. Save the key, this ID and the expiry in your secret manager, and replace the key ahead of that date.